**Briefing: Zoom Rooms scopes that are easy to confuse**

Several granular OAuth scopes for Zoom Rooms look alike. The pairs below come from the `granular-scopes.md` reference in the partner-built Zoom plugin, part of Anthropic's knowledge-work-plugins repository, which assigns scopes to Zoom API endpoints. The suffix `:admin` or `:master` is the scope's level.

**`room_control` and `room_controls`.** Use Zoom Room controls maps to `zoom_rooms:update:room_control`, without a final s. Update E911 digital signage maps to `zoom_rooms:update:room_controls`, with one. Both come in `:admin` and `:master` forms.

**`room` and `room_location`.** Updating a room's profile takes `zoom_rooms:update:room`. Change a Zoom Room's location has a distinct scope, `zoom_rooms:update:room_location:admin` or `zoom_rooms:update:room_location:master`.

**`list_devices` and `device_profile`.** List Zoom Room devices uses `zoom_rooms:read:list_devices` at either level. Get device information does not use that resource. The reference lists it only with `zoom_rooms:read:device_profile:admin`, the admin scope it shares with Get a device profile.

**`list_calendar_resources` and `calendar_resource`.** List calendar resources by calendar service uses the plural list form, `zoom_rooms:read:list_calendar_resources:admin`. Get a calendar resource by ID uses `zoom_rooms:read:calendar_resource:admin`. Adding a resource to a calendar service takes `zoom_rooms:write:calendar_resource:admin`, and deleting a resource takes `zoom_rooms:delete:calendar_resource:admin`. All four are admin-only.

**`account_settings` and `room_settings`.** The Zoom Rooms Account group uses `zoom_rooms:read:account_settings` for Get Zoom Room account settings and `zoom_rooms:update:account_settings` for Update Zoom Room account settings, each at `:admin` or `:master`. Scopes with the `room_settings` resource belong to the Get and Update Zoom Room settings endpoints instead.